**Recipe: a JavaScript-first workflow file for Claude API access through WIF**

*Makes:* a GitHub Actions job that holds an identity token ready for Workload Identity Federation (WIF), which exchanges it for a short-lived Anthropic access token to the Claude API.

*Have on hand:*

- A repository in which you can edit workflow files and grant `id-token: write`.
- Your Anthropic organization ID, copied from the Claude Console's Organization page at `platform.claude.com/settings/organization`.
- A federation issuer, a service account and a federation rule in that organization.

```yaml
name: Call Claude
on: push

jobs:
  call-claude:
    runs-on: ubuntu-latest
    permissions:
      id-token: write
      contents: read
    steps:
      - name: Fetch GitHub OIDC token
        uses: actions/github-script@v8
        with:
          script: |
            const fs = require('fs');
            const token = await core.getIDToken('https://api.anthropic.com');
            fs.writeFileSync('/tmp/gha-jwt', token);
```

*The permission.* Identity tokens are opt-in: GitHub issues one only when the job explicitly requests it. Here `id-token: write` is set on the job, next to `contents: read`. Setting it at the workflow level is equally valid.

*The script.* `actions/github-script` gives JavaScript users the fetch that a shell step would do with curl. `core.getIDToken` is awaited, and `fs.writeFileSync` saves the resulting JWT to `/tmp/gha-jwt`.

*The argument.* The string passed to `core.getIDToken` is the audience, and it becomes the token's `aud` claim. A curl step sets the same thing by adding `&audience=https://api.anthropic.com` to `$ACTIONS_ID_TOKEN_REQUEST_URL`. The counterpart in the federation rule, the resource that decides which runs can authenticate, is `"audience": "https://api.anthropic.com"` inside `match`.